**I was about to cram our internal user ID into a vault's `displayName`, since that seems to be the only free-text field. Is there a cleaner spot in the PHP SDK?**

There is: `metadata`. When you create a vault (a store for MCP server credentials) in the Claude Managed Agents beta, `$client->beta->vaults->create` accepts a `metadata` array that can tie the vault to a user in your own system. That leaves `displayName` free for a human-readable name. The returned object has an `id` that begins with `vlt_`.

```php
$vault = $client->beta->vaults->create(
    displayName: 'Alice',
    metadata: ['external_user_id' => 'usr_abc123'],
);
echo $vault->id . "\n"; // "vlt_01ABC..."
```